Aisha has a script that asks Claude Code for a one-off summary of the day's commits. The run starts and ends without her typing anything, yet she wants its usage grouped under her team's claude.ai Project in the organization's reports. For a one-shot `claude -p` run, the tool is the `CLAUDE_CODE_ATTRIBUTION_PROJECT` environment variable, set to the Project's ID before Claude Code starts:

```bash
export CLAUDE_CODE_ATTRIBUTION_PROJECT=4b1d7e2a-9c3f-4e8a-b6d1-2f5a7c9e0b13
claude -p "Summarize today's commits"
```

The same variable is how a Project gets applied to teammates in split panes. It has to be in place before launch in that case as well.

No startup line naming the Project appears in a `claude -p` run, so Aisha should check the ID against the Project's address herself. Reporting usage by Project needs a Claude Enterprise plan and an organization that is eligible for Project tags.